**Identifying senders: production bridge versus local demo**

A production chat bridge built as a Claude Code channel (a research preview MCP server type that Team and Enterprise organizations must enable) decides who may talk to Claude by checking the platform's user ID, and it delivers outgoing text by POSTing to that platform. The local `webhook.ts` walkthrough in TypeScript simplifies both parts: outgoing text goes to a server-sent events stream, and an inbound POST is trusted only when it carries the value `dev`, with 403 returned otherwise. That value travels in the `X-Sender` header.

```ts
const allowed = new Set(['dev'])
const sender = req.headers.get('X-Sender') ?? ''
if (!allowed.has(sender)) return new Response('forbidden', { status: 403 })
```